A mobile app team wants an agent to prepare releases: create a fresh changelog file, change the version string in an existing config file, and run the test script. They had planned three separate handlers in their own backend.

Three prebuilt tools in the Claude Managed Agents `agent_toolset_20260401` match those steps. The `write` tool writes a file to the local filesystem, which suits the new changelog. For the version bump, `edit` performs string replacement in a file, swapping the old string for the new one. Running the tests falls to `bash`, which executes bash commands in a shell session.

All three are on when the toolset's `default_config` has `"enabled": true`. In a `cloud` environment Anthropic runs them on the session's container; in a `self_hosted` one, the team's worker supplies and runs them.